**A pilot in one channel needs planning before you save**

Ingrid leads a product group that wants to trial Linear ticket filing by Claude in a single channel for two weeks. Her plan is to save the setup first, then switch it on for the pilot channel afterwards.

Claude Tag works the other way around for a first credential. The first credential added for a service such as Linear from the **Claude's connectors** tab is on in every workspace and channel as soon as it is saved. If this is the organization's first Linear credential, clicking **Connect** would let Claude file tickets and post status updates from threads well beyond the pilot channel.

Ingrid's admin should therefore settle where the new connector applies before saving it. The tab is under **Organization settings > Claude Tag > Claude's connectors**, and **Connect** is the click that saves the Linear connector.